**Which web_fetch URL source attributes carry a `tools` list**

Two of the four attributes under `client_tool_results` and `server_tool_results` contain a list of tools, and two contain nothing. These blocks belong to web_fetch's `url_sources` in `anthropic_beta_agent`, the public beta Anthropic Terraform provider's data source for a Managed Agents agent, and they describe whose results supply fetchable URLs. The pair with a `tools` list is `except` and `only`. The pair whose nested schemas have no fields at all is `all` and `none`.

```
tools.agent_toolset_20260401.configs.web_fetch.url_sources.server_tool_results.except.tools
tools.agent_toolset_20260401.configs.web_fetch.url_sources.server_tool_results.only.tools
tools.agent_toolset_20260401.configs.web_fetch.url_sources.server_tool_results.all
tools.agent_toolset_20260401.configs.web_fetch.url_sources.server_tool_results.none
```